Marcus builds tools for real estate analysts. His instinct is to paste his quality standards for a market report into the agent's instructions, and he is puzzled to find them saved as separate files in his project instead.

The launch-your-agent skill has a reason for that layout. It describes Claude Managed Agents in terms of a brain (the model plus harness), hands (the sandboxed execution environment) and a session (the persistent event log). In the skill's account, the thing Claude Managed Agents adds beyond those three is the Outcome grader, part of the Outcome primitive that pairs a rubric with a grader and an iteration bound.

Because of the grader, the skill's build kit treats `outcome.md` and `evals/` as first-class files rather than prompt text. Marcus's interview answers about what counts as done, and his evidence for it, feed the grader through those files.